**Design note: a settings dashboard must show each value's dependency**

A dashboard built on the Compliance API endpoint `GET /v1/compliance/organizations/{organization_id}/settings` displays the enforced state after policies are applied, which may differ from what is configured in the admin console. Four settings depend on something outside their own value, so the dashboard explains that dependency beside each one.

*Provisioning.* `sso_provisioning_mode` falls back to `login_only` whenever the enforcing mechanism is inactive, regardless of stored configuration. `jit_advanced` and `jit_permissive` require single sign-on to be enabled, while `scim_advanced` and `scim_permissive` require directory sync. The tile for `login_only` warns that another mode may be stored.

*Code execution reach.* `code_execution_domain_allowlist_template` governs chats and Cowork. It is `custom` (the admin-added domains in `code_execution_domain_allowlist`), `package_managers` (those domains and package managers) or `full_egress` (all domains). While network access is off, the template is null and the domain list is empty.

*Inference hooks.* These ask the organization's endpoint for a verdict on prompts. Inside `inference_hooks_configuration`, `enabled` and `validate_prompts` must both be true for prompts to be inspected. Repeated endpoint failures pause the calls and set `circuit_breaker_tripped` to true, which also makes `enabled` false. The tile shows "paused" for that state, because each prompt that would be inspected is then handled as one that got no verdict.

*Cowork telemetry.* `cowork_otlp_content_capture` lists what Cowork's OpenTelemetry export may include, from `assistantResponses`, `rawApiBodies`, `toolContent`, `toolDetails` and `userPrompts`. Whenever `userPrompts` is listed, `assistantResponses` is listed too. An empty list renders as "none". Null renders as "decided per device", since the organization has saved no list and each device's configuration applies, or Cowork's default where a device has none.